**Q: Which of Claude Code's two sandbox modes is the stricter one? I figured auto-allow must loosen what commands can touch.**

Neither has tighter limits than the other. In Claude Code's Bash sandboxing, both sandbox modes, regular permissions and auto-allow, apply the same limits on where Claude's shell commands can write and which websites and servers they can connect to. A sandbox mode controls something else: how often Claude Code asks you to approve sandboxed commands. Regular permissions follows your permission rules and permission mode, while auto-allow approves most sandboxed Bash commands for you. The choice is about how much you review. Keep in mind that with auto-allow, commands can change or delete files in writable folders with no prompt.